A tractor dealer's troubleshooting chat saves what the farmer types but never saves the answers, so "I tried your second suggestion" points at nothing. The Claude Messages API is stateless, and without a message thread both roles must be resent.

A `ConversationManager` class built on the Anthropic Python SDK handles each turn in one `send` method:

```python
class ConversationManager:
    def __init__(self, client: anthropic.Anthropic, model: str, system: str = None):
        self.client = client
        self.model = model
        self.system = system
        self.messages = []

    def send(self, user_message: str, **kwargs) -> str:
        self.messages.append({"role": "user", "content": user_message})
        response = self.client.messages.create(
            model=self.model,
            max_tokens=kwargs.get("max_tokens", 16000),
            system=self.system,
            messages=self.messages,
            **kwargs
        )
        assistant_message = next(
            (b.text for b in response.content if b.type == "text"), ""
        )
        self.messages.append({"role": "assistant", "content": assistant_message})
        return assistant_message
```

It appends the user turn, sends the model, system prompt and full history with `max_tokens` defaulting to 16000, stores the reply under the `assistant` role, and returns the reply as a string.